**Q: If I add a site to `allowed_hosts` so that `web_fetch` can read it, that only affects `web_fetch`, correct? This is on Claude Managed Agents.**

Not correct. `allowed_hosts` belongs to the environment, and a site you list there is opened to the sandbox as well, the container where the agent's tools execute. It isn't scoped to the web tool.

The setting that belongs to the web tool itself is `allowed_domains`. When you know the target sites in advance, put them in the tool's `allowed_domains`. If the environment's `networking` is `limited`, list the same sites in `allowed_hosts` too, since `limited` networking restricts `web_fetch` and `web_search` to the hosts on that list. Under `limited`, then, both lists are needed, and the sandbox gains access to those sites along with the tool.